**Keeping the work Claude has already written**

Starting over is a poor fix for a Claude response that ran out of room partway through a long manual, because the developer wants the missing part of that manual. The Claude API can instead treat the stop as a pause, hand over a resumption token, and continue the same assistant turn when a later request presents the token. This beta capability is called Resumable Messages.